**Q: If Claude Code's auto mode has a second model checking everything, won't it get in the way of normal stuff like editing files or installing packages?**

Routine work passes through. In Claude Code's Auto permission mode, a separate classifier model reviews most actions before they execute, but it's looking for escalation beyond what you asked for, not ordinary development steps.

Everyday actions it waves through include local edits within your project, installing dependencies from your lock file, and read-only requests. The dependency case is specifically about installs from the lock file; piping downloaded code straight into a shell is something the classifier is designed to block. These guardrails are still evolving, so the exact allow list may shift over time.